# Decision guide: cloud session, Remote Control, project, or scheduled task

Claude Code has several features for work that continues away from the keyboard. The right one depends on where the session runs and how many sessions the work needs.

**One task should keep going after the laptop is shut.** Start a cloud session, which is a Claude Code session that runs on cloud infrastructure. It continues once the laptop is closed, and any device can be used to check on it or steer it.

**A session already running on your computer needs attention from a phone or browser.** Use Remote Control. Sessions in the terminal, in an IDE, or in the Desktop app with **Local** selected execute on your own machine, so they are not cloud sessions. Remote Control is the feature that reaches them from a phone or browser.

**One body of work calls for many cloud sessions.** Use a project, in which Claude starts the sessions and keeps track of them for you. Check one requirement first: the threads in a project need the Claude GitHub App installed on every repository they clone. This holds no matter how you connected GitHub, including through `/web-setup`.

**Work should begin on a schedule or from a trigger.** Use cloud scheduled tasks. Every scheduled or triggered run executes as its own cloud session.

| Need | Feature | Where the work runs |
| :- | :- | :- |
| Task that outlasts a closed laptop | Cloud session | Cloud |
| Reach a local session remotely | Remote Control | Your machine |
| Many sessions, one body of work | Project | Cloud |
| Scheduled or triggered runs | Cloud scheduled tasks | Cloud |